Getting two OpenTelemetry headers, `traceparent` and `baggage`, onto requests from the Anthropic TypeScript SDK takes two propagators registered as one. The SDK sends those headers through the global propagator, which is set with `setGlobalPropagator` on the `propagation` object of `@opentelemetry/api`. Create a `W3CTraceContextPropagator` and a `W3CBaggagePropagator`, then wrap the pair in a `CompositePropagator`; `@opentelemetry/core` exports all three classes.

```typescript
import { propagation } from "@opentelemetry/api";
import { CompositePropagator, W3CBaggagePropagator, W3CTraceContextPropagator } from "@opentelemetry/core";

const propagators = [new W3CTraceContextPropagator(), new W3CBaggagePropagator()];
propagation.setGlobalPropagator(new CompositePropagator({ propagators }));
```